**`cases[].arms.with[].skippedPaidGraders`**

`cases[].arms.with[].skippedPaidGraders` is a per-run flag in the JSON result of Claude Code's `claude plugin eval`. It is `true` when the cost ceiling, set with `--max-cost-usd`, caused that run's judge graders (the checks scored by a judge model) to be skipped. The score of such a run isn't comparable, so leave it out of any trend you chart.